**Q: Two things about my Bedrock finetuning file for Claude. Does every row need a system prompt? And can I leave my `id` and `category` columns in for bookkeeping?**

No to both. Under the dataset rules in the August 2024 Claude Cookbook tutorial on finetuning Claude 3 Haiku on Amazon Bedrock, the `system` field of an example is optional, so a row can omit it. Extraneous keys are not allowed, which means `id`, `category` and similar fields have to be stripped out before you upload.

The dataset is a JSONL file with one JSON object per line, and the structure for each line has just `system` and `messages`. This line has no system message and no extra keys:

```json
{"messages": [{"role": "user", "content": "user message"}, {"role": "assistant", "content": "assistant response"}]}
```